When a prompt calls for up-to-date documentation, a short phrase added to it requests a lookup. One example is "Configure a Cloudflare Worker script to cache JSON API responses. use context7", and another is "Create a Next.js middleware that checks for a valid JWT in cookies. use context7". In both, the words "use context7" are how a user calls on Context7, Upstash's documentation plugin in the Claude marketplace.